**New to the Helm chart here. Where do the client cert and key go when a self-hosted Claude Managed Agents server on Kubernetes uses `oauth_exchange`?**

They go in a Kubernetes Secret. The `oauth_exchange` supplier gets short-lived tokens for a model gateway, and it can need certificate files for calling your assertion callback and a client secret. Set them up in three steps:

1. Store the certificate files, plus the client secret if you have one, in a Secret.
2. Put that Secret's name in the server chart's `server.extensionFiles.secretName` value.
3. In the `credentials` settings, set `cert_file`, `key_file`, and `secret_file` to the files' paths under `/run/cma-server/extension-files/`.

If you started from a sample with paths such as `/etc/callback/client.pem`, change them to that directory.